Giving one repository its own monthly budget for Claude Code Review or PR Steward happens in that repository's **Edit** dialog. Inside it, the **Monthly spend limit** row offers **Add limit** or **Change**; the Owner types an amount into the **Code review** field or the **Steward** field and confirms with **Save**. The dialog opens from the **Edit** control next to the repository in **Organization settings > Claude Ship**.